**Q: I keep getting `400 Bad Request` from my Claude deployment in Microsoft Foundry whenever I use code execution. Plain messages are fine. Is this a bug?**

Check the hosting option, because on a deployment hosted on Azure that error is by design. Foundry runs Claude either hosted on Azure or hosted on Anthropic, and code execution, Agent Skills, programmatic tool calling and the Files API are available only on the Anthropic-hosted kind. Using any of them against an Azure-hosted deployment returns a 400.

To get them, create a new deployment of the model's Hosted on Anthropic version and pass its deployment name in `model`.

Claude Code handles the difference itself: it detects a deployment hosted on Azure and adapts its feature set automatically.